A game developer adding status icons to a terminal tool has to choose between colorful emoji and plain symbols, and she wants them to display properly on her teammates' machines too. Token Weather, the Claude Code mod in anthropics/claude-code-playground that shows context-window use as weather, faced the same choice. Its first icons were emoji, and they turned out not to be in the test terminal's font.

The mod switched to single-width text symbols, which, according to its README, line up in any terminal font. The set it uses now is ☀ for Clear, ☁ for Cloudy, ☂ for Showers, ☇ for Storm and ↯ for Compact soon. One of them appears in the single line that the mod draws above the prompt.